**The `hook skipped` line for Claude Code mods**

`my-mod: tool.call hook skipped: threw Error: boom` is an example of the one-line message Claude Code produces when a mod's hook fails. Its parts are the mod's name (`my-mod`), the event the hook handled (`tool.call`), and the reason for the failure (`threw Error: boom`). There is no single fixed place to read the line, since its location depends on the session.